**Q: Can't I just use the smartest Claude model for my whole app and never think about it again? Or, if money gets tight, the cheapest one?**

Either shortcut can hurt you, because the model you pick in the Claude API affects both quality and cost. Defaulting to the smartest model can leave you with a surprisingly high API bill. Always choosing the cheapest model risks output that doesn't hold up.

Anthropic's four tiers trade these off differently. Claude Fable 5.1 is the most capable and costs more than Claude Opus 5, while Claude Haiku 4.5 is the fastest and lowest cost. Claude Sonnet 5 balances intelligence, speed and cost. Test 20 or 30 representative examples from your workload and keep the cheapest model whose output you would actually ship.